"The founder's playbook: Building an AI-native startup," which Anthropic published on May 14, 2026, contains founder stories alongside its frameworks and exercises. The companies named as sources of those stories are Ambral, Anything, Carta Healthcare, HumanLayer, and Vulcan Technologies. Anthropic indicates that stories from additional companies are included as well.